Calling the Claude API under your workload's identity takes nothing more than read access to one file when you use the file-based Idira Secure Workload Access (SWA) setup. For that reason, no process other than the workload should be able to read it. The file in question is where spiffe-helper stores the JWT-SVID, the JSON Web Token that carries the SPIFFE ID.